Five separate services at a furniture-assembly help desk call Claude, some through the Messages API and one through Managed Agents sessions. The lone maintainer wants to see individual model calls and tool runs in her monitoring tool, and she dreads adding timing code to five repositories.

She doesn't have to edit any of them. With Claude Platform's OpenTelemetry export, the Claude API can emit a span, a trace record, for each model request and for each tool use that the API runs. It covers Messages API requests and Managed Agents sessions, and the spans are viewable in her observability platform with no code changes.

An organization admin adds a destination in the Claude Console, naming the platform's OTLP endpoint and how to authenticate with it. The organization picks that third-party service. Once traces are delivered, the service holds them outside Anthropic, under its own retention and access controls.